**How to start an always-on Managed Agents worker in Python**

An always-on worker for self-hosted Claude Managed Agents sandboxes (beta) is a long-running process that polls the work queue continuously. Because it only sends HTTPS requests outward, the host does not have to expose an endpoint to Anthropic.

1. Create the working directory, here `/workspace`, before launching anything. The worker expects it to exist already, and the user that runs the worker must be able to write to it.
2. Set `ANTHROPIC_ENVIRONMENT_KEY` and `ANTHROPIC_ENVIRONMENT_ID` in the process environment. The environment key is the credential the worker authenticates with.
3. Run this program, which uses the Python SDK:

```python
import asyncio
import contextlib
import os
import signal
from anthropic import AsyncAnthropic
from anthropic.lib.environments import EnvironmentWorker


async def main() -> None:
    environment_key = os.environ["ANTHROPIC_ENVIRONMENT_KEY"]
    environment_id = os.environ["ANTHROPIC_ENVIRONMENT_ID"]
    async with AsyncAnthropic(auth_token=environment_key) as client:
        worker = EnvironmentWorker(
            client,
            environment_id=environment_id,
            environment_key=environment_key,
            workdir="/workspace",
        )
        task = asyncio.create_task(worker.run())
        loop = asyncio.get_running_loop()
        for signum in (signal.SIGINT, signal.SIGTERM):
            loop.add_signal_handler(signum, task.cancel)
        with contextlib.suppress(asyncio.CancelledError):
            await task


asyncio.run(main())
```

The key appears twice: once as `auth_token` on the `AsyncAnthropic` client and once as `environment_key` on `EnvironmentWorker`.

4. Stop the worker with `SIGINT` or `SIGTERM`. The signal handlers turn either signal into `task.cancel`. Cancellation gives the worker the chance to stop the work item it is handling and to upload memory files that changed, which killing the process would not allow. Wrapping the `await` in `contextlib.suppress(asyncio.CancelledError)` lets `main()` return normally after the cancellation.